**Writing help-center copy for affected customers. How should I explain being restricted compared with being banned?**

On Claude Platform, these are the two kinds of action Anthropic can take on a user profile, and the ban is the more severe. Under a restriction, Anthropic limits how it serves the end customer until the restriction ends, and some of their requests might still succeed in the meantime. Under a ban, Anthropic has stopped serving the end customer where the ban applies and has no plan to serve them there again. Don't promise a banned customer a date or a fix: a ban carries no end date, and the customer has no way to clear it.